**Questions and answers: documents, folders and logs in the Ideals plugin**

*What is the Ideals plugin?*
It is an entry in the Claude marketplace through which users can search, manage, and update an Ideals project from Claude. Its page is claude.com/marketplace/plugins/vdr-ideals.

*Which listed tools are named for folders?*
Three of them are: `create_folder`, `create_folders` and `get_folder_documents`.

*Does the plugin offer document summaries?*
The listing says that users can search and summarise documents, and the tool list includes `get_document_summary`.

*What is listed for copying or taking material out?*
Copying is represented by `copy_documents`. A tool called `download_file` also appears, as do two tools that begin with "export": `export_document_index` and `export_activity_logs`. The second has a counterpart named `get_activity_logs`.

*How many document deletion tools does the listing show?*
Two appear under separate names. One is `delete_documents`, and the other is `delete_documents_from_recycle_bin`.

*Are other deletion tools listed?*
Yes. For people and groups, the Ideals plugin names `delete_users` and `delete_groups`. They sit alongside `add_users_to_project`, `create_group` and `get_group_details` as user and group management tools.

*Is there anything for questions?*
The Ideals plugin lists both `ask_question` and `answer_question`.